**Calling `videoHelper->startVideo()` in the Zoom Video SDK for Linux should start bringing in the other participants' video, correct?**

No, that call starts your own camera. In the Zoom Video SDK for Linux, helpers such as `videoHelper` control only your own streams. Seeing another participant is a separate action: you subscribe to that person's VideoPipe. The video-sdk/linux skill of the Zoom plugin, in Anthropic's knowledge-work-plugins repository, lists this among its key learnings under the heading "Helpers Control YOUR Streams Only" and refers readers to `concepts/singleton-hierarchy.md`, its 5-level navigation guide to the SDK.